Cox Communications and Accenture agreed on an operating model before building any AI product. The model defined how execution would run between Cox's traditional IT teams and its new AI Center of Excellence. Katherine Mohrig, who leads Accenture's Cox engagement, said in a June 29, 2026 Claude case study: "We had to make the operating model concrete, down to almost a task level, across the AI product development life cycle." She contrasted this with a "high level, directional hub-and-spoke" model.